Opening a previously saved filter in the TRES Finance ledger through a link takes one ID and nothing more, written as `?savedFilters=<id>`. Two other parameters follow the same one-value pattern but take a string instead of an ID: `description` and `globalSearch`. All three are documented as single-value parameters in tres-ledger-link, the skill in the TRES Finance plugin for Claude Code that builds filtered URLs for the ledger's Transactions tab.